The managing partner of an established penetration testing firm is gathering proof of credibility so her staff can use Claude for offensive tool development. She has a stack of employees' personal vulnerability credits and wonders whether they suffice. For Red Team Access in Anthropic's Cyber Verification Program (CVP), a cybersecurity or penetration testing firm needs one item, and it must be in the firm's own name. The options are a CVE Numbering Authority listing, full membership in the Forum of Incident Response and Security Teams (FIRST), a recent CVE credit, or a testing accreditation such as CREST, CHECK, or FedRAMP 3PAO. Linking to a public registry or issuer page speeds up the review. The tier is for organizations on Enterprise or the API, it also requires attesting to security controls, and having the proof doesn't guarantee approval.